**Looking up a plugin's shares in Rust**

To see the shares recorded for one organization plugin, a Rust application requests `GET /v1/organizations/plugins/{plugin_id}/shares` and receives `Page<PluginShare>`. Anthropic's Rust SDK makes that request through `list`, which accepts `ShareListParams` and sits on `client.organization().plugins().shares()`. Listing is the only operation on the shares resource, so adding or removing a share cannot be done from it.